For a wedding-planning checklist app, the developer wrote a loop that tags every message in the conversation for reuse. Long chats now carry a dozen tags, and the code is getting hard to follow.

Those tags are prompt-caching breakpoints: `cache_control` markers telling the Claude API where a reusable prefix ends. A single request may carry at most 4 of them, so tagging every message goes past the limit.

This app has no need to choose exact positions, so the simplest option fits. Pass `cache_control` once as a top-level parameter of `messages.create()`, alongside `system` and `messages`, rather than inside any block:

```json
"cache_control": {"type": "ephemeral"}
```

The API then places the breakpoint on the last cacheable block automatically. Explicit markers on individual blocks remain the tool for fine-grained placement, such as ending the cached part at a shared preamble, within the cap of 4.